Fallback models are a beta feature of the Messages API, configured through a request's `fallbacks` list, which the C# and Go SDKs spell `Fallbacks`. With Claude Opus 5.6 (`claude-opus-5-6`) as the requested model, every entry in that list has to be a permitted fallback model. Listing any other model can make the request return a 400 error. Code migrating from Claude Sonnet 5.6 should replace any Sonnet model that it names as a fallback.